**Q: I've built classifiers before and I'm wary of unvalidated ones. What did MagicSchool test its Haiku 4.5 moderation layer against, and what did it find?**

According to Chris Rohlfs, MagicSchool's Staff Data Scientist for AI Trust, Safety, and Quality, the K-12 AI platform validated the layer against established external benchmarks and its own user data. He said MagicSchool found that the Claude Haiku 4.5-driven layer accurately flagged concerning cases without overflagging benign content, and that it outperformed alternative moderation services at the speed and volume MagicSchool requires. Rohlfs described the layer as an additional check that helps teachers identify when students enter potentially concerning content. It is one of multiple layers of defense, which also include prompting that MagicSchool regularly tests across real and synthetic edge cases.